# Pre-delete checklist for plugin automation (Claude Enterprise Plugins API)

Work through these checks before a script sends `DELETE /v1/organizations/plugins/{plugin_id}` for a plugin that it treats as its pipeline's own. The inventory also holds plugins that members and administrators created in claude.ai, and deletion is permanent.

1. **Marketplace type.** Delete works in a `manual` marketplace. A Git-synchronized marketplace returns `400`, so remove the plugin from the repository or remove the marketplace in claude.ai.
2. **Plugin creator.** The plugin's `created_by` must be an `api_actor` whose `api_key_id` belongs to one of the pipeline's keys, such as `{ "type": "api_actor", "api_key_id": "apikey_01Nq9vN6rT2zH7uW4bX5mR8s" }`. Any other value, `null` included, fails.
3. **Version creators.** A delete also removes versions that other people added. Apply the same test to every version on every page of the list. The Python SDK fetches further pages automatically:

```python
client = anthropic.Anthropic()

versions = client.organization.plugins.versions.list(
    "plugin_01Hq3vX8kZcN2mB7pR4tY9wL", limit=50
)
for version in versions:
    print(f"{version.id}: {version.created_by}")
```

   One failing version is enough to rule out an automatic delete.
4. **Side effects.** An organization-owned plugin's installation settings disappear with it. The API also accepts a delete of a member's plugin, even after that member has left, and it withdraws the shares and removes the plugin for its owner.
5. **Reversible alternative.** An organization-owned plugin can be withheld instead. Set its organization-wide installation setting to `not_available`, then remove or set to `not_available` each group setting returned by `GET /v1/organizations/plugins/{plugin_id}/installation_settings`, because group settings override the organization-wide value for their members. Issue these writes sequentially. Removing the organization-wide setting later returns the plugin to its marketplace's default. Withholding this way does not stop a plugin already in a Claude Tag Bundle from loading there.